**So I was poking at a spend limit from the Claude API and there's this `auto_raise` thing nested in it. What's supposed to be inside?**

In the example response of Get Spend Limit (`GET /v1/organizations/spend_limits/{spend_limit_id}`, part of the beta organization API), `auto_raise` is an object with three fields:

```json
{
  "auto_raise": {
    "expires_at": "2019-12-27T18:11:19.117Z",
    "reverts_to": {
      "amount": "50000",
      "type": "amount"
    },
    "spend_limit_increase_request_id": "spend_limit_increase_request_id"
  }
}
```

The first, `expires_at`, is a timestamp. The second, `reverts_to`, is a nested object, shown with a string `amount` of `"50000"` and a `type` of `"amount"`. The third is `spend_limit_increase_request_id`, a string that holds a placeholder value in this example.